**Reading the Inference hooks endpoint health area**

Claude Enterprise organizations that use Inference hooks can watch their AI security server, the endpoint that returns allow or deny verdicts, from the Inference hooks settings page. Five items appear there. **Endpoint status** reads Healthy, Tripped, Not enforcing, or, before an endpoint is saved, Not configured. **Failures per minute** averages webhook failures across the last 2 minutes. **Block rate** gives denials as a fraction of verdicts and is displayed only while the rollout percentage is under 100. **Circuit breaker tripped** tells when the breaker last tripped, if ever; the breaker stops enforcement after sustained failures attributable to your server. **Recent errors** lists individual failures.

That list has a short memory. It holds the 10 latest failures and empties an hour after the final one. Each entry has a time, an error type, and one of two categories: `webhook_error` points to your endpoint or the connection, and `relay_error` points to Anthropic's own systems. Neither request content nor your endpoint URL is ever shown.

Two readings can mislead. First, a clean panel doesn't prove health. The panel is best-effort, and when Anthropic can't read the counters it displays zero failures and no errors without reporting a problem of its own. Second, a high **Failures per minute** doesn't imply a trip, since it includes network and DNS errors that never move the breaker. `DlpWebhookTransportError` is the example: the connection failed or dropped before a full answer came back. It doesn't count toward the breaker, and a network problem on Anthropic's side can produce it too.